An aquarium-maintenance assistant pulls water-test readings through tools all day. Its developer asked the Claude API to drop old readings, then compared the app's stored conversation before and after each call and saw no change.

That comparison cannot show anything. Context editing, a beta feature enabled with the header `context-management-2025-06-27`, runs server-side before the prompt reaches Claude, and the application's copy of the history stays complete. The report of what happened comes back in the response field `context_management`. Inside it, `applied_edits` lists one object for each edit that was applied, labeled by `type`, with statistics on the content and the input tokens cleared:

```json
"context_management": {
  "applied_edits": [
    {
      "type": "clear_tool_uses_20250919",
      "cleared_tool_uses": 8,
      "cleared_input_tokens": 50000
    }
  ]
}
```

Here tool result clearing removed 8 tool uses, worth 50,000 input tokens.